**I'm brand new to Zoom's Probe SDK and trying to picture the overall flow before I write anything. Am I right that you set up some main object first and then run the tests in steps?**

Yes, that is the shape. The object is called `Prober`, and the lifecycle is `Prober` initialization followed by staged diagnostics. This pattern is recorded in the Probe SDK validation notes of the partner-built Zoom plugin for Claude (repository anthropics/knowledge-work-plugins), which list it among the lifecycle and architecture patterns confirmed from the sample repository `zoom/probesdk-web`. In practice, your code initializes `Prober` first, and the diagnostic work comes afterward in stages.